Three things are done separately for every kind of traffic a Claude API application carries: the latency profile, the ranking of possible changes and the report. An interactive path gets its own set, and a nightly job gets another. Keeping them apart avoids one blended number that covers both and gives a false picture. The separation applies only where the code really has more than one kind of traffic.